**Q: I've used hookify for a while and figured the `require-tests-run` example is active as shipped. Is it on by default?**

It isn't. The `require-tests-run` example in the hookify plugin, part of Anthropic's claude-plugins-official repository, ships disabled, with this line in its YAML frontmatter:

```yaml
enabled: false
```

The rule's own note spells out its effect and when to use it: "This rule blocks stopping if no test commands appear in the transcript. Enable this rule only when you want strict test enforcement." Its action is `block` on the `stop` event, so once enabled it is meant to prevent Claude from stopping until a test command such as `npm test`, `pytest` or `cargo test` appears in the transcript.